A chief financial officer is reviewing a budget request and asks whether anyone has made money back on autonomous AI or whether the returns are still forecasts. Anthropic's The 2026 State of AI Agents Report speaks to that question. In the survey Anthropic conducted with Material in late 2025, 80% of organizations, or 8 in 10, reported that their AI agent investments were already delivering measurable economic returns. Anthropic describes this as "not projected value or pilot results, but actual ROI," meaning return on investment. Another 1 in 10 said they expected agents to deliver more economic impact in the future. He should read the 80% as what respondents reported and believed, drawn from over 500 technical leaders in the United States.